**Q: Can I use `Edit(*)` as a fence so Claude Code only touches files in my working directories?**

Don't depend on it for that. A file-tool `(*)` allow rule such as `Edit(*)` pre-approves the tool only in the working directories, but that limit doesn't hold everywhere, for two reasons. First, Claude Code versions before v2.1.317 treat the rule as the bare tool name, `Edit`, which pre-approves paths outside the working directories too. Second, later versions can behave that way as well if Anthropic turns the working-directory limit off.

The same caution covers `Write(*)` and `NotebookEdit(*)`. When you need the tools confined, configure Claude Code to block file-tool reads and writes outside the working directories instead of counting on the `(*)` form of an allow rule.